When a subagent still has `web_search` or `web_fetch` available but every call returns `url_not_allowed`, compare its domain allow-list with the coordinator's. In Claude Managed Agents multiagent sessions (beta), lists with no overlap produce that symptom: the tool isn't removed, and nothing gets through it. The remedy is to keep each delegated agent's `allowed_domains` within the set that the coordinating agent allows.